**Q: Can a Claude Code skill know what effort setting I'm on?**

It can. Put `${CLAUDE_EFFORT}` in the skill's content, and Claude Code substitutes the current effort level. The value is one of five: `low`, `medium`, `high`, `xhigh`, or `max`. A skill can use it to tailor its instructions to whichever effort setting is active when it runs.

```yaml
---
name: review-changes
description: Review the current changes
---

The effort level is ${CLAUDE_EFFORT}.
At low or medium, report only the most serious problems.
At high, xhigh, or max, review every changed file in detail.
```

In a session set to `high`, the first line of that `SKILL.md` body reaches Claude as `The effort level is high.`